**Q: If I make a mistake in the label block list, Claude Desktop will show an error, won't it? I haven't seen one, so I figure we're fine.**

The absence of an error doesn't prove that, because mistakes fail in two ways on the local Microsoft 365 connector. If the `sensitivityLabels` list isn't valid, the connector stays turned off until you fix it. If the list is in the wrong place or its field name is misspelled, nothing is blocked, and managed devices show no error. In both cases, `main.log` in Claude Desktop's logs directory says what is wrong. The list belongs inside the Microsoft 365 entry in `managedMcpServers`.